Prompt and response text is absent from Safety Cases and Safety Notices, so on Claude Platform reading a flagged message is a separate step that starts with getting an access token. The other two jobs in the beta Safety Cases API each map to a scope on the Console Admin API key. Answering a Safety Case that Anthropic sent is permitted by `write:compliance_review_cases`. Listing and opening the cases and notices themselves is permitted by `read:compliance_review_cases`.